**Codeless 403 when billing customers, though they all pay Anthropic directly**

*I checked each customer's billing and it's in order. Every customer-billed request still gets `permission_error`. I believed only the customer's payment setup counted.*

Your organization's arrangement counts as well. In Claude Platform linked billing (beta, Claude API), if Anthropic doesn't bill your organization directly, it can't bill customers on your behalf. Those requests get `403 permission_error` with no error code. The remedy is to bill customers from an organization that pays Anthropic directly.

Rule out the other codeless 403s too: a customer's access token used on an endpoint that doesn't take it, or a batch created by an organization limited to billing customers. A problem with how the customer pays shows up differently, as 403 `user_profile_not_billable`.